# Collaboration in Claude Science: an overview

Claude Science used to be a separate desktop app. That app has closed, and Claude Science is now something you turn on inside Claude. Anyone who worked in the old app can bring that work over at claude.ai/move-claude-science.

Inside Claude, a research group can collaborate in three ways: passing an analysis to colleagues, writing up the results jointly, and building on a common set of projects, skills, and plugins. Not every route is necessarily open to every group. On Team and Enterprise plans, an Owner decides which kinds of sharing are on.

**Passing on an analysis.** The **Share** control at the top of a chat produces a view-only snapshot of that chat. One category is excluded: chats added from the Claude Science desktop app can't be shared with this control.

**Writing together.** Joint write-ups happen in Claude Docs. Ask Claude for a doc with a request such as "Turn these results into a Claude Doc I can share with my lab." Then open the doc and select **Share** to invite people. Those who have edit access can write at the same time, leave comments, and ask Claude to make changes.

**Building on common methods.** A pipeline saved as a skill lets each lab member run identical steps on their own data. A plugin is the larger package, bundling several skills together with the connectors those skills use. Sharing a skill or a plugin is possible only on a Team or Enterprise plan.